Full context goes to outside counsel, a high-level account goes to leadership, and HR receives a version with no privilege analysis in it. That is how the depth of a summary varies by audience when it is drafted from a privileged investigation memo in the Employment Counsel plugin of Anthropic's claude-for-legal repository. The skill that applies these three levels is `/investigation-summary`, part of the plugin identified as `employment-legal`.